# How to Display Screen Shares in a Zoom Custom UI App on Windows

In the Custom UI mode of the Zoom Meeting SDK for Windows, shared screens are drawn in the share render, an SDK child window separate from the video container that holds participants' video. These steps follow the partner-built Zoom plugin in the anthropics/knowledge-work-plugins repository, and `pMgr` is the Custom UI manager.

**Step 1: Create the share render and hide it.** Pass the parent window and a rectangle, register a listener, and keep the render hidden until a share begins.

```cpp
pMgr->CreateShareRender(&pShareRender, hParentWnd, rc);
pShareRender->SetEvent(&shareListener);
pShareRender->Hide(); // Hidden until someone shares
```

**Step 2: Respond when sharing starts.** The signal arrives through `onSharingSourceNotification`. Give the render the share source ID, show it and set a view mode, which is either `CSM_FULLFILL` or `CSM_LETTER_BOX`.

```cpp
pShareRender->SetShareSourceID(shareSourceID);
pShareRender->Show();
pShareRender->SetViewMode(CSM_FULLFILL); // or CSM_LETTER_BOX
```

**Step 3: Destroy it in its place at the end of the meeting.** The share render is the third of four teardown calls. The render slots for video go first, then the container, then the share render (only if one was created), and the manager's global cleanup comes last.

```cpp
pContainer->DestroyAllVideoElement();
pMgr->DestroyVideoContainer(pContainer);
pMgr->DestroyShareRender(pShareRender);
DestroyCustomizedUIMgr(pMgr);
```

Teardown is not always in the app's hands, because the SDK may destroy containers by itself, for instance when a meeting ends. The `onShareRenderDestroyed` callback on `ICustomizedUIMgrEvent` is the point at which the app can null out `pShareRender`.